Who connects the bucket and key when a company's Claude requests travel through a vendor's product, such as a coding assistant? The vendor does. The company's part is to ask the vendor for setup instructions, and to leave the Claude Console alone where cloud resources for those requests are concerned. With the bucket and key connected, the vendor also performs the last step, enabling Enterprise Frontier Safeguards, Anthropic's beta program, inside its own product.